**Any terms to read before sandboxing an agent with a customer's token?**

*First time using Linked billing. Before I hand a customer's OAuth access token to an agent in a sandbox, is there anything contractual I need to look at, and who answers questions?*

Yes: read section 4.1(b) of the Linked Billing Beta Terms, published at https://www.anthropic.com/legal/linked-billing-terms. Do it before you run an agent in a sandbox with a linked customer's access token, the credential that bills only that customer.

Take any question about section 4.1(b) to your Anthropic account team. Keep in mind as well that Claude Platform OAuth is a Beta Service, so its endpoints, parameters, and behavior can change during the beta.